Accepting or refusing another user's request to start Smart Summary (Zoom's AI-generated meeting summaries) comes down to two methods in the Zoom Meeting SDK for Windows: `Approve()` and `Decline()`. A third method, `GetSenderUserID()`, tells the app who asked. The Zoom plugin's example in Anthropic's knowledge-work-plugins repository stores that ID before answering:

```cpp
unsigned int requesterId = handler->GetSenderUserID();
handler->Approve();  // or handler->Decline();
```

All three are methods of `IMeetingApproveStartSmartSummaryHandler`, and a pointer to it comes with the callback `onSmartSummaryStartRequestReceived`.